Grant Guardian, the Patrick J. McGovern Foundation's Claude-powered tool for reviewing nonprofit finances, starts from an upload. Sabra Williams, IT Manager at the United Way of Greater Philadelphia and Southern New Jersey, described it this way: "You simply upload a nonprofit's financial documents, and Grant Guardian automatically generates a financial report that's easily interpretable to all, even those without an extensive finance background."